**Converting an inline PDF block to an uploaded one**

When Python code that embeds a PDF in a Claude Messages API request is changed to use an uploaded copy, the `media_type` and `data` keys go away. Only a type and an identifier remain:

```python
# Inline: three fields
{"type": "document", "source": {"type": "base64", "media_type": "application/pdf", "data": pdf_data}}

# Uploaded: two fields
{"type": "document", "source": {"type": "file", "file_id": file_upload.id}}
```

The second form is the Files API source. It is not an option on Amazon Bedrock or Google-managed Google Cloud, where only base64 works; on Microsoft Foundry it requires a Hosted on Anthropic deployment.